**Separating token spend from web search, code execution and session time**

To see how much Claude spend went to tokens, web search, code execution and Claude Managed Agents session time (`session_usage`), group by `cost_type`. To divide the token portion by kind of token, group by `token_type`, whose rows are all marked `cost_type: "tokens"`. With the two together, token cost appears per token type next to the rows for web search, code execution and session usage. The page-size parameter `limit` ignores both dimensions. They are `group_by[]` values on the Claude API's beta Get Cost By Dimension endpoint, `GET /v1/organizations/analytics/cost`.